**Can a Claude artifact handle files? I'd like to export our entries and also let people attach things.**

Both directions are possible. For downloads, an artifact (the interactive page Claude builds for your request) can give people a file to save, like a spreadsheet or PDF of the entries. Ask Claude for it in plain words, for example: "Add a button that downloads this week's priorities as a spreadsheet." Uploads have a condition on who can do them: people in your organization who can edit the artifact can upload files to it. Examples of files they can add are images, PDFs and spreadsheets saved as CSV.